An agent that plans over multiple steps and corrects itself draws on advanced reasoning patterns, and one whose memory persists and learns across sessions draws on multi-layered memory architectures. Those two capabilities, together with custom tool integrations for Claude on Vertex AI, make up the three topics of an on-demand technical workshop listed on claude.com. Its title is "Building with Advanced Agent Capabilities for Claude on Vertex AI".